Several seconds of quiet in a streamed Claude response isn't by itself a sign of failure. If the next thing to arrive is a brief note about what Claude found and what it does next, the wait was expected timing. Such a note is a progress update, shown through a beta display setting on the Messages API, and a delay of that size ahead of it is ordinary.